A scheduled deployment belongs to Claude Managed Agents, Anthropic's beta harness for running Claude as an autonomous agent on managed infrastructure. It makes agent runs recur on a cron schedule. Scheduled execution is one of the workload needs that Managed Agents is best for, alongside long-running execution and stateful sessions, and scheduled deployments are the feature that provides it.